**Before sending long documents to Claude on Bedrock, I'd like to measure their size in tokens. Does that go through the Anthropic client like my message calls do?**

It takes a different route. On Amazon Bedrock's `bedrock-runtime` endpoint, token counting is done through Amazon Bedrock's own `CountTokens` API, which you call with an AWS SDK. It also works only on select Claude models, so confirm that your model is among them before you build a size check around it. The token counting page's Availability section lists this endpoint as Amazon Bedrock (`bedrock-runtime`). AWS documents the API at https://docs.aws.amazon.com/bedrock/latest/userguide/count-tokens.html.